`previous_list_etag` and `current_list_etag` are optional string-or-null fields of `org_claude_code_managed_settings_assignments_updated`, the Claude Compliance API activity for replacing an organization's Claude Code assignment list, which maps user groups to managed-settings profiles by rank. `previous_list_etag` is the list's version tag immediately before the change. `current_list_etag` is its version tag immediately after the change.